Yusuke Kaji's team at Rakuten measured task completion ratio alongside cost per task in order to balance intelligence and cost. It sent Claude Fable 5 the work where the extra capability changed the outcome and left the rest to smaller models. In Anthropic's July 2026 article, Kaji said the math favored Fable 5 because it got more done with fewer tokens and fewer wrong turns and needed less hand-holding.